Bug reports keep reaching Daniel for problems he fixed weeks ago. He publishes a Claude Code plugin marketplace for a consulting agency, his colleagues are running old versions, and he would like to flip something in his catalog so that everyone stays current.

The catalog file, `marketplace.json`, has no field that turns on auto-update for users. In Claude Code that choice sits with the user or with an admin, which leaves Daniel two routes. He can ask each colleague to run `/plugin` in a Claude Code session, go to **Marketplaces**, and turn on auto-update there. Alternatively, an admin at the agency can set `autoUpdate` in managed settings, which spares Daniel from asking people one by one. Neither route involves editing the marketplace's own file.